**Q: I assumed the Cucumber Studio MCP server could only search scenarios by tag, and that action words had to be listed in full. Is that how it works?**

No, action words have a tag search tool of their own. The Cucumber Studio MCP server, a Model Context Protocol (MCP) server that lets AI assistants retrieve data from Cucumber Studio, provides three tools for action words:

- `cucumberstudio_list_action_words`
- `cucumberstudio_get_action_word`
- `cucumberstudio_find_action_words_by_tags`

The third one, `cucumberstudio_find_action_words_by_tags`, is the counterpart of the scenario tool `cucumberstudio_find_scenarios_by_tags`. Note the naming: the get tool uses the singular `action_word`, while the list and find tools use the plural `action_words`.